`ANTHROPIC_AUTH_TOKEN` is the environment variable that gives the `ant` CLI and the Anthropic SDKs (Python, TypeScript, C#, Go, Java, PHP, Ruby, Rust) their credential for Admin API requests that set up customer-owned storage on Google Cloud Storage. That feature of Enterprise Frontier Safeguards (EFS, beta) keeps Sealed Safety Data in your bucket. Set the variable to an access token with the `org:admin` scope, and unset `ANTHROPIC_API_KEY`.

```bash
export ANTHROPIC_AUTH_TOKEN="<org:admin access token>"
unset ANTHROPIC_API_KEY
```